Allowing a Git host on a self-hosted Claude Managed Agents server lets the server reach that host's public addresses and nothing more. When the hostname resolves to a private address, such as an internal server entered as `code.example.com:8443` in `git.allowed_hostnames`, a second entry is needed. The operator repeats the hostname, this time as plain `code.example.com` with the port left off, in `git.private_hostnames`, a list that lives in the settings file only.